**Why new messages may not get through to a Claude Managed Agents session**

A user in a conversational session sends a follow-up, and it is held up. One cause is an earlier tool call that is still paused for confirmation: in Claude Managed Agents, when async tools are not in use, such a call blocks new messages. Waiting longer will not clear it, because the pause has no time limit. Look for a tool-use event with `evaluated_permission` set to `ask` that was never answered, and send `user.tool_confirmation` for it.